Before a TypeScript program can create an `AnthropicGoogleCloud` client and call Claude Models on Google Cloud (Anthropic managed), Anthropic's first-party Claude API delivered through Google Cloud, the matching library has to be present in the project. It is published on npm under the name `@anthropic-ai/google-cloud-sdk`, and one command installs it:

```bash
npm install @anthropic-ai/google-cloud-sdk
```